**Asking Claude Tag for a model your organization doesn't offer**

*Q: If I tell Claude in a Slack thread to switch to a model we don't have, it just quietly picks the closest one, right? I'd like to know before I try it mid-task.*

No, it doesn't substitute another model. When you ask Claude Tag (Team and Enterprise plans) for a model that isn't on your organization's available list, Claude tells you that the model isn't available, and the thread stays on the model it was already using.

The footer of each Claude reply names the model that handled it, so you can confirm there that nothing changed. To find a model you can switch to, ask for the list in the same thread:

```text
@Claude what models can I use here?
```